**Q: I left Cloud sessions off under the unified HIPAA configuration, so nothing scheduled can run in the cloud, right?**

No, scheduled tasks have an independent switch. In a Claude Enterprise organization with the unified HIPAA configuration, the **Scheduled tasks** toggle lives at **Organization settings > Capabilities > Automation**, and whenever it is on, developers' cloud scheduled tasks run regardless of whether **Cloud sessions** is off.

Turn the toggle on if you want cloud scheduled tasks; otherwise confirm that it is off. Expect a catch-up when you do enable it: each task that came due while the toggle was off runs a single time, somewhere between seconds and about an hour after you switch it on.